**Q:** I admin our Claude Desktop fleet. After migrating from our cloud provider to Claude Enterprise, a task that uses a local folder showed **Manually approve**, and later it showed **Automatically approve**. Nobody changed it. What happened?

**A:** That sequence is expected. A scheduled task migrated from Claude (third-party), the app on your cloud provider, arrives in Claude Enterprise set to **Manually approve** if it uses folders or files on the computer. When Claude Desktop then moves the task to the cloud, it switches to **Automatically approve**, provided your organization allows that mode. In either mode, a moved task's runs read, change and run commands on files in its folders without waiting for approval, and delete files there only after a person approves.